Rafael, the only sysadmin at an architecture firm with a Claude Enterprise plan, corrected the email setting for the Claude app in the Google Admin console yesterday. Today architects still cannot get to their seats, and he is sure he changed the right field.

He may have changed only one of two places. Google Workspace configures SCIM auto-provisioning, which creates seats in Claude, separately from SAML attribute mapping, which shapes what single sign-on sends. The two settings sit on separate tabs within the same app, and admins sometimes update one and miss the other. Since Claude matches logins to seats by an exact email match, Rafael needs to verify both locations: the Auto-provisioning settings and the SAML attribute mapping section of the Claude app. Admins of Console organizations that provision through SCIM should check both tabs as well.